**Q: System prompt alone: enough for non-promptable status on Claude?**

No. A system prompt does help, so keep it, but Claude Platform counts an offering as non-promptable only when your product enforces limits of its own. Those limits have to restrict what end customers can send, what they can see, or both. Take a wine-pairing feature: on the sending side, customers could be unable to change the prompt or add instructions. On the seeing side, Claude could return product IDs through structured outputs, and your code would look them up and display your own data. The full definition of the category is in Anthropic's "Promptable and non-promptable offerings" page.